**Q: I thought extended thinking in the Python Agent SDK was just on or off. What are the real choices?**

There are three. `ThinkingConfig`, which controls extended thinking, is a union of three `TypedDict` variants. With `ThinkingConfigAdaptive` (`type: "adaptive"`), Claude adaptively decides when to think. `ThinkingConfigEnabled` (`type: "enabled"`) enables thinking with a specific token budget and requires an integer `budget_tokens`. `ThinkingConfigDisabled` (`type: "disabled"`) turns thinking off, but only where the model and provider allow it, so it is not a guaranteed off switch.

```python
from claude_agent_sdk import ClaudeAgentOptions

ClaudeAgentOptions(thinking={"type": "adaptive"})
ClaudeAgentOptions(thinking={"type": "enabled", "budget_tokens": 20000})
ClaudeAgentOptions(thinking={"type": "disabled"})
```

Pass whichever one you choose to the `thinking` option of `ClaudeAgentOptions`.